Mei's team reaches Claude through Claude Platform on AWS and works with AWS credentials. She wants to fetch a skill version's files, but the command a friend sent her points at `api.anthropic.com` and expects a Bearer API key.

On Claude Platform on AWS, the Download Skill Version Content endpoint (beta) is called at a regional host, and the request is signed with AWS SigV4, the AWS request-signing scheme:

```bash
curl https://aws-external-anthropic.$AWS_REGION.api.aws/v1/skills/$SKILL_ID/versions/$VERSION/content \
    -H 'anthropic-version: 2026-10-21' \
    --aws-sigv4 "aws:amz:$AWS_REGION:aws-external-anthropic" \
    --user "$AWS_ACCESS_KEY_ID:$AWS_SECRET_ACCESS_KEY" \
    -H "x-amz-security-token: $AWS_SESSION_TOKEN" \
    -H "anthropic-workspace-id: $ANTHROPIC_AWS_WORKSPACE_ID"
```

The access key pair goes in `--user`, the session token in `x-amz-security-token` and the workspace ID in `anthropic-workspace-id`. Mei gets the skill version's content back as a zip archive.